`limits` is a required field in the JSON that an LLM gateway returns to Claude Desktop's `GET /api/oauth/usage` request. It holds one entry for each limit on the user, and the entry's `kind` identifies the limit: `session` is a 5-hour limit, `weekly_all` is a weekly limit, and `spend` is a spend limit. Kinds that the gateway doesn't have are left out. For a user with no limit, the gateway sends an empty list. An entry for a weekly limit looks like this:

```json
{"kind": "weekly_all", "percent": 18, "resets_at": "2027-01-11T00:00:00Z"}
```